Custom component paths are entries in a Claude Cowork plugin's `plugin.json` manifest that point to component locations. Anthropic's create-cowork-plugin skill shows four keys for them:

```json
{
  "commands": "./custom-commands",
  "agents": ["./agents", "./specialized-agents"],
  "hooks": "./config/hooks.json",
  "mcpServers": "./.mcp.json"
}
```

The `agents` key here takes an array of paths. Paths specified this way supplement auto-discovery of components and do not replace it.